**I halve my screenshots before returning them, and now Claude's clicks land up and to the left of the button. What did I miss?**

The reverse conversion. Resizing is often needed with the Claude API's browser use tool (`browser_toolset_20260801`), because the API rejects screenshots and zoom images instead of downscaling them when they exceed the model's image size limits. A stricter per-image limit also applies once a request holds more than 20 images. After resizing, Claude's coordinates refer to the smaller image, so multiply them by the inverse of your factor before dispatching. In Python:

```python
FACTOR = 0.5  # applied to screenshots before returning them

def to_browser_pixels(target):
    return round(target["x"] / FACTOR), round(target["y"] / FACTOR)
```